**Q: I'm fairly new to building agents. Someone told me Claude Sonnet 5.5 got about 20% cheaper to run for agent work. Where would a saving like that come from?**

It comes from a lower price for reading the prompt cache. Anthropic halved the cache read price on Claude Sonnet 5.5, taking it from $0.20 to $0.10 per million tokens. Anthropic's explanation is that long agent conversations read from the prompt cache on every turn, so an agent incurs that charge again and again as its conversation goes on.

By Anthropic's account, the result is that Claude Sonnet 5.5 runs around 20% cheaper on most agentic work. That figure is approximate and covers most agentic work, not all of it. The 50% cut applies to the cache read price itself, while the roughly 20% describes the overall cost of running the work.